**A report that doesn't yet reflect a new cost code**

If a Claude Enterprise usage or cost report looks unchanged soon after you relabel a claude.ai project, allow for a delay of some hours. Usage with no project isn't covered by any project's labels, and not every Claude product counts toward them. These are properties of project tags, the key-and-value labels such as `team` set to `research` that the beta Admin API can set.